At a climbing gym, the route-setting agent's receiver treats every authentic message from Anthropic as an order to go looking for jobs, whatever the message says.

Only one event type should start a webhook-triggered self-hosted worker in Claude Managed Agents (beta on the Claude API and Claude Platform on AWS): `session.status_run_started`. Anthropic's sample Python handler checks the type right after signature verification succeeds:

```python
event = client.beta.webhooks.unwrap(raw.decode(), headers=headers)
if event.data.type != "session.status_run_started":
    return {"status": "ignored"}, 200
```

In this code `client` is an `anthropic.AsyncAnthropic` instance, and `raw` and `headers` are the request's body and headers; the sample wraps the `unwrap` call in a `try` block that answers 401 on a bad signature. A verified event of any other type is answered with HTTP 200 and the body `{"status": "ignored"}`. The handler returns at that point and starts no work.